A software developer considering a job at a digital bank wanted to know which AI tools its engineers were likely to work with. Anthropic's customer story about N26 gives two indications. N26 was integrating Claude Code to support its engineering teams and boost productivity. The bank also planned to pioneer adoption of Anthropic's most advanced models and capabilities, including new Claude versions and the Agent SDK, which it intended to use for addressing complex scenarios. The developer noticed the difference in status between the two statements. The Claude Code integration was described as under way, while adoption of new Claude versions and the Agent SDK was described as a plan. Both were presented as part of a deepening partnership between N26 and Anthropic.